**Q: I'm confused. I pay for my own Max plan, with no company involved, yet Claude Code says "Remote Control is disabled by your organization's policy". What organization?**

If the error doesn't mention `disableRemoteControl`, it's one from an earlier login. On a Pro, Max, or Ultra plan, this message means Claude Code is still signed in under a Team or Enterprise organization, so it checks that organization's Remote Control policy. Run `/status` inside Claude Code to see the plan and organization your sign-in is using. To sign in again under your current plan, run these two commands in order:

```bash
claude auth logout
claude auth login
```